An entity that sues over a Contribution to the Anthropic SDK for Rust, or over the Work (the Anthropic product) it went into, claiming direct or contributory patent infringement, loses the patent licenses it was granted under the contributor agreement for that Contribution or Work. The loss takes effect on the filing date. Cross-claims and counterclaims count, and the target may be the Contributor or any other entity. The rule closes section 3 of the project's Individual Contributor License Agreement v2.2.